Requests about putting Zoom on a site ("add zoom to website", "embed zoom meeting"), joining from code ("join meeting programmatically", "meeting bot"), join trouble ("join meeting failed", "joining meeting timeout", "waiting room"), or hiding details ("hide meeting password") all match trigger phrases listed by one skill in the Zoom plugin of anthropics/knowledge-work-plugins. So does the plain phrase "meeting sdk". The skill that lists them is `build-zoom-meeting-sdk-app`, the plugin's reference for the Zoom Meeting SDK.